**Surely our server has to download the whole workbook to pull the Purview label out itself? I was about to enable Send file content in Inference hooks.**

You can leave it off. With file checks (beta) in Inference hooks, a Claude Enterprise feature, Anthropic reads Microsoft Purview Information Protection labels from the bytes of Word, Excel, PowerPoint and PDF files and reports the result in the file frame, whichever way **Send file content** is set. At its default of off, the file frame contains none of the file's bytes or text.

That applies to file frames only. **Check prompts and tool calls** is on by default, and while it's on, your AI security server also receives prompt frames. One of those can include text extracted from a file that you allowed.